**I know the Agent Proxy's checks carry header values by default. Is that also true for traffic to the Anthropic API itself?**

No. For Anthropic API connections through the self-hosted Agent Proxy, a single check can cover a Claude Code session's connections, and that check doesn't include headers.

Token redemption sends some other data. To exchange the token a runner or session presents for its Anthropic token, the proxy can also send the request's path. That path is unredacted, but the query string is left off. When a runner registers, these calls carry the secret the runner starts with to Anthropic so it can be checked. That secret is the environment secret or, for an on-demand runner, the single-use secret its `spawn-runner` hook receives.